**`guardrail_trace` on Claude apps gateway Bedrock upstreams**

`guardrail_trace` is an option for Bedrock upstreams of the Claude apps gateway, and it first appeared in Claude Code 2.1.314. Its job is logging: it records which Amazon Bedrock guardrail filter fired on a request. The text that matched the filter is left out of what it logs, so the record identifies the filter and not the content that triggered it.